Only the release team's Slack channel has any use for the deployment bucket, yet Mei's IAM role currently accepts Claude from every channel in her company. Her trust policy matches the Subject prefix plus `*`, which is the minimum for a Claude Tag AWS role and admits every agent in the organization. An agent is Claude's identity in one Slack channel.

Where the use case allows, the strongest form pins the role to specific agents. Mei uses `StringEquals` on `identity.anthropic.com/agents:sub` with one full subject, or a JSON array of full subjects.

She copies the release channel's subject from its **Advanced** tab. If the tab shows none, she can learn it from CloudTrail after a first sign-in under the prefix condition. Before adding any subject, she checks that it starts with her **Subject prefix**, `wimse://identity.anthropic.com/org/<your organization ID>/agent/`.